**Q: Preserved-thinking migration, Claude API, three-arm test. Do I need to rerun my eval for the first arm?**

No new run is needed. Arm 1 is your harness exactly as it stands today, and its number is the score your eval already produced. That existing score is the baseline for the migration, which fixes history edits that invalidate earlier `thinking` blocks on models with preserved thinking, such as Claude Fable 5.1.

The new runs belong to Arm 2 (the unchanged harness with `drop_block`, which drops invalidated reasoning instead of failing the request) and Arm 3 (the fixed harness with `drop_block`). All arms share one frozen set of inputs. One condition applies: the existing score is a clean baseline only if those runs got no 400 errors from the preserved-thinking check.